Next week a hotel-management product switches to a new client library for the welcome notes that Claude Opus 4.5 writes for guests. The team wants those notes to stay marked as AI-generated and needs a checklist item that shows the swap changes nothing there.

The item concerns Anthropic's text watermark and has three steps:

1. Review the library's settings for `temperature`, `top_p`, and `top_k`.
2. Inspect the request body that the library actually sends for the same three sampling parameters.
3. Remove whichever of them it sets.

Both places get checked because a framework or client library might supply these parameters without the application asking. A non-default value for any of them means the output might not carry the watermark on Claude Opus 4.6, Claude Sonnet 4.6, Claude Opus 4.5, Claude Sonnet 4.5, Claude Haiku 4.5, and Claude Opus 3.